# Decision guide: matching the next step to a lead's signal

The lead-triage skill in Anthropic's Small Business plugin comes with a happy-path example built on sample leads. Its top three entries show how a recommended action follows from what a lead last did.

**Read the entry first.** Each ranked lead lists a name, a company and a numeric score, then the most recent activity with its type and how many days ago it occurred. A brief note adds context such as lead age or fit with the ideal customer profile (ICP), and a recommendation closes the entry.

**If the lead replied with a product question,** address the question and offer a demo. Sarah Chen of Acme SaaS (score 78) asked about API limits, so the advice is to open with that question and offer a 20-minute demo.

**If a good-fit lead looked at pricing but ignored outreach,** soften the approach. Marcus Webb of Loop Analytics (score 64) visited the pricing page twice in a week without replying. The example suggests sharing a case study instead of asking again for a demo.

**If the lead only opened an email and is aging,** make one more value-add touch before deprioritizing. For Priya Nair of BuildFast (score 51), that touch is an ROI one-pager.

**Check the age label.** The example places the 12-day-old lead (Sarah Chen) in the "prime window" and calls the 18-day-old lead (Priya Nair) "approaching stale."

**Choose what happens next.** Below the ranking, the example offers the owner two actions: follow-up email drafts for chosen leads, requested with a phrase like "draft for 1 and 2", and proposed call slots for chosen leads, requested with a phrase like "find times for Sarah and Marcus".